A team calling Claude through Amazon Bedrock's `bedrock-runtime` can request conversation summaries by using the InvokeModel API and placing the beta in the body of the request. Teams on other platforms have beta access too: Microsoft Foundry, Claude Models on Google Cloud (Google managed or Anthropic managed), Claude Platform on AWS, Amazon Bedrock and the Claude API itself. The feature in each case is on-demand compaction, whose beta name is `compact-2026-09-04`.